**Code review: budget handling in a Claude Managed Agents client (Python SDK)**

The change under review adds a session budget, a hard cap on a session's list cost, meaning its consumption priced at public list rates. The intended cap is $25.00.

```python
session = client.beta.sessions.create(
    agent=AGENT_ID,
    environment_id=ENVIRONMENT_ID,
    budget={
        "type": "limit",
        "max_list_cost": {"amount": "25.00", "currency": "usd"},
    },
)
```

**Comment 1: `amount`.** The API rejects `"25.00"`. The field takes cents as an integer string above zero, without leading zeros, and it is a string so that no float rounding is applied. Trimming it to `"25"` would set a cap of twenty-five cents. The correct value is `"2500"`.

**Comment 2: `currency`.** The code must be uppercase ISO-4217, and only `USD` is supported.

**Comment 3: `type`.** `"limit"` is right and is the only value this field takes.

```python
session = client.beta.sessions.create(
    agent=AGENT_ID,
    environment_id=ENVIRONMENT_ID,
    budget={
        "type": "limit",
        "max_list_cost": {"amount": "2500", "currency": "USD"},
    },
)
```

**Comment 4: the resume plan.** The change description proposes resuming a paused session by adding a small increment to the old `max_list_cost`. That can fail. A new cap must be strictly greater than the list cost already consumed, and consumed cost usually sits a fraction past the old cap when the session pauses. An increment that is too small produces a 400: `budget.max_list_cost must be greater than the session's consumed list cost`. Read the session's `usage.list_cost` and compute the new cap from that figure. Lowering a cap is also allowed, under the same condition.